Spreading `props.parameters` straight into a component fails silently when the wire format changes, according to the design notes of Anthropic's copilot-kit-ag-ui quickstart. Those notes list three version-dependent shapes in which CopilotKit's runtime can hand over tool arguments: a typed object, an object in which every number is a string, and an object whose nested arrays come as JSON strings. The quickstart guards against this by normalizing the structure and running the arguments through coercing zod schemas before a component mounts, work that is done in `web/src/viz/renderers.tsx`.